Following a colleague's tip, a DevOps engineer named Luca added `CLAUDE_CODE_AUTO_MODE_SERVER=0` to his environment, hoping Claude Code would stop asking for approval behind the team's gateway. It still asks. His environment also contains `CLAUDE_CODE_DISABLE_EXPERIMENTAL_BETAS=1`.

Both variables can work against him. In Claude Code's auto mode, a classifier checks actions before they run, mostly on the server wherever server-side checks are on. Either variable can turn the server's checks off, and the `0` doesn't stop the prompts or denials.

Deleting only the first may not be enough. Before February 16, 2027, setting `CLAUDE_CODE_DISABLE_EXPERIMENTAL_BETAS=1` while `CLAUDE_CODE_AUTO_MODE_SERVER` is unset turns the server's checks off, apart from exceptions documented for disabling pre-release capabilities.

On v2.1.337 or later, Luca has the gateway pass the checks through, removes the `0`, drops the betas variable if the gateway doesn't need it, and restarts Claude Code.